**Before listing a host that already works**

A print shop's developer is tidying up. Claude already submits jobs to the shop's queue server because the channel's environment, the sandbox that Claude works in, allows the host. He wants to make that permission explicit.

In Claude Tag, an allow domain entry in a Bundle permits only `GET`, `HEAD`, and `OPTIONS` requests on port 443 by default. On a host that the environment already allows, it can take access away, such as by breaking client certificates or refusing `POST` requests. Any method or port that must keep working belongs in the match fields. In Python:

```python
client = anthropic.Anthropic()

domain = client.beta.organization.claude_tag.bundles.domains.create(
    "capp_011CZkZjLP1cWxj5EtMmdgbq",
    match={
        "hosts": ["queue.example.com"],
        "methods": ["GET", "HEAD", "OPTIONS", "POST"],
    },
    action={"type": "allow"},
)
```

The Claude Tag API is in beta, for Claude Enterprise organizations only.